**Q: I'm new to prompting. I put research, drafting and editing into one giant prompt for Claude and the results are uneven. Would splitting it up actually help, or is that just more work?**

Splitting has a name, prompt chaining: you break a complex task into smaller subtasks and give each one its own prompt. Reference answers in Anthropic's Claude Cookbook guide on retrieval augmented generation (RAG), published July 2, 2024, say that chaining prompts improves Claude's accuracy and consistency. The reason they give is that each subtask gets Claude's full attention, which produces fewer errors than doing everything at once. In your case that means one prompt for the research, a second for the draft and a third for the edit. This is general guidance as of July 2024, not a measurement on one model version.